Context management, Anthropic's name for context editing and the memory tool on the Claude Developer Platform, was introduced on September 29, 2025 to address a problem Anthropic saw in production agents. As these agents take on more complex tasks and generate more tool results, Anthropic said, they often exhaust their effective context windows. Developers are then left with two choices: cut the agent's transcripts, or accept degraded performance.